Why would a correct key be refused every time? A genomics lab asks this after its Claude Managed Agents session tries to fetch sequencing files with a client that uses AWS SigV4 signing. The secret is stored in a vault as an `environment_variable` credential, and it works fine from a laptop.

With this credential type, the sandbox only sees an opaque placeholder, and the real value is swapped in at egress, after the request has left. A client that computes a signature from the secret does that computation inside the sandbox, so it signs with the placeholder. The service rejects the request.

Secret-derived signing therefore doesn't fit this credential type. Register a custom tool instead. The agent emits an `agent.custom_tool_use` event, and your application checks its `evaluated_permission`. If the call is allowed, the application makes the signed request with the secret it holds and returns a `user.custom_tool_result` event.